**ZDR status of MCP tunnels: not eligible**

Zero data retention, abbreviated ZDR, is a data handling category for which MCP tunnels on Claude Platform are marked not eligible. The tunnels connect a workspace to private Model Context Protocol (MCP) servers and are a research preview. The data-flow boundary and subprocessor details appear under Security model on the MCP tunnels on Claude Platform page. Cloudflare, which provides the outbound transport, acts as a subprocessor for this preview.